# Choosing a Claude Code hook event

Hooks are commands that Claude Code runs when a given event occurs. Picking one starts with a prior question: does the job need a hook at all?

**Prompt or hook?** An instruction written in CLAUDE.md, the project's instruction file for Claude, is usually followed but sometimes missed. "Run Prettier after every file edit" is a typical case. If the action has to happen every time without fail, move it out of the prompt and into a hook.

**Which event?** Match the event to the moment when the command needs to run.

| You want to | Event | When it runs |
|---|---|---|
| Stop a dangerous operation, such as modifying production files | `PreToolUse` | Before a tool call |
| Reformat files after edits | `PostToolUse` | After a tool call completes |
| Keep a log of all executed commands for compliance | `PostToolUse` | After a tool call completes |
| Act on your prompt before Claude processes it | `UserPromptSubmit` | When you submit the prompt |
| Act once Claude's reply is done | `Stop` | When Claude finishes responding |
| React to Claude's notifications | `Notification` | When Claude sends a notification |

The two tool events divide the work by timing. Blocking has to happen ahead of the call, which is the role of `PreToolUse`. Formatting and logging follow the call, which suits `PostToolUse`. Sending yourself a notification when Claude finishes a task is another common reason people write hooks.

The five events in the table are common choices and not the complete set; Claude Code offers many more.